Streamlined workflows and better output are the benefits claimed for one MCP integration listed as a plugin in the Claude marketplace. The mechanism, as its provider explains it, is that the MCP "systematically and securely instructs Large Language Models (LLMs) to query insights from our database into their systems". The provider making these claims, and the owner of the database being queried, is Third Bridge.